Anthropic's External Researcher Access Program, which awards free API credits for high-priority AI safety and alignment research, receives thousands of applications each month. Because of that volume, Anthropic is unable to provide individual responses to all applicants. Limiting replies helps keep the free, high-volume program sustainable. Anthropic also reserves the right to reject submissions for any reason and cannot explain the decision to each individual applicant.